Matching an agent count to a setting in Claude Code is straightforward when Claude writes dynamic workflows. For under 5 agents, choose `small`; under 10 corresponds to `medium`; under 50 corresponds to `large`. If you would rather give no target and let the task determine the scale, choose `unrestricted`. All four are values of the workflow size guideline, which Claude treats as a target and not as a hard cap.